**Decision guide: sorting an issue with the claude-cookbooks review-issue command**

The `review-issue` command in Anthropic's `anthropics/claude-cookbooks` repository has Claude place a GitHub issue in one of six types before drafting a reply. These questions lead to the type.

**Is it gibberish, a test post, off-topic or malicious?** It is Spam/Noise. Claude recommends closing it without comment and flags any security concerns.

**Does the issue already exist, or has it been addressed?** It is a Duplicate. Claude references the original issue or pull request and closes it as a duplicate if appropriate.

**Is someone sharing an external project or resource?** It is a Community Resource. The repository is for cookbook issues, not community showcases, so the author is thanked and redirected, and the issue is then closed. The command's sample reply suggests the #share-your-project channel on Anthropic's Discord or the r/ClaudeAI community on Reddit.

**Does it ask about usage or API behavior, or seek clarification?** It is a Question. Claude answers directly when possible, links to the documentation at https://docs.claude.com and cites specific cookbook examples if they apply. For ongoing discussion it suggests Discord at https://anthropic.com/discord. If the question turns out to concern an API bug, Claude directs the author to report it at the appropriate channel.

**Does it report broken code, broken links or incorrect information in the cookbooks?** It is a Bug Report.

**Does it propose new content or a significant addition?** It is a Cookbook Proposal.

Bug reports and proposals each have their own reply guidelines in the command, covering verification of the bug and evaluation of the proposal.